A raw JSON schema, meaning a Claude API tool definition whose input schema the developer writes by hand, is the format for three situations. The first is the manual approach to tool use. The second is an SDK that has no tool runner support. The third is PHP's `BetaRunnableTool`, which pairs a run closure with a hand-written schema. With the Tool Runner (beta) in Python, TypeScript, Java, Go or Ruby, the schema is generated automatically instead.